**Q: How can our security team see which MCP servers and skills people are calling through Claude?**

Lasso Security offers that through its Claude Compliance API integration. It gives security teams centralized visibility into who is using Claude, what they are doing, and which MCP (Model Context Protocol) servers and skills they invoke. Each interaction is classified against customer-defined policies, with a full audit trail for compliance.

The Compliance API is the interface through which security platforms access Claude activity, available to Claude Enterprise plans and Claude Platform customers. For Claude Platform, it excludes conversation content (prompts and model responses). Claude Enterprise customers need the Primary Owner to enable the API, then an access key, before following the Lasso Security setup guide.